With `fixedEffort:` set on a `ClaudeLanguageModel`, every request made through that model uses one Claude effort level. This option of the beta Claude for Foundation Models Swift package wins over any per-request reasoning hints from Apple's Foundation Models framework. Choose a value that the model accepts: its `ClaudeModel` lists which of `low`, `medium`, `high`, `xhigh` and `max` apply, and certain models take no effort setting whatsoever.

```swift
ClaudeLanguageModel(name: .opus5_5, auth: auth, fixedEffort: .xhigh)
```